To tell gym members apart, the developer of a Java fitness-coaching backend has been typing each member's number into the prompt text sent to Claude. The Claude API offers user profiles for attaching a profile to a request, and in the Java SDK they are non-beta.

Profiles have their own service on the client, with three operations:

```java
client.userProfiles().create(...)    // make a profile
client.userProfiles().retrieve(id)   // fetch one by id
client.userProfiles().list()         // list profiles
```

Creating a profile returns an id, which the backend can store next to the member's record. Each later message request for that member passes the id through a builder call on `MessageCreateParams`:

```java
.userProfileId(id)
```

Because the feature is non-beta, the `MessageCreateParams` to import is the one in `com.anthropic.models.messages`, and the request is sent with `client.messages()`.